**Covering gaps in an Agent Skill author's own usage**

An author's personal way of using an Agent Skill with Claude can leave gaps. Colleagues help close them. Hand the Skill to teammates, watch how they work with it, and find out whether it triggers at the expected moments, whether its instructions read clearly, and what it lacks. Folding those responses into the Skill completes the process of gathering team feedback.